You are free to choose where in your project a Claude Code subagent's validation script lives, with one condition. Wherever you put the file, the hook configuration must point to that same path. The `db-reader` example stores its script at `./scripts/validate-readonly-query.sh` and repeats that location in its `PreToolUse` hook:

```yaml
hooks:
  - type: command
    command: "./scripts/validate-readonly-query.sh"
```

The setting that must agree with the file's location is the hook's `command` field.